**Spara agents: website chat only?**

Chat is one of four channels. According to Spara's plugin listing in the Claude Marketplace, Spara's AI agents "talk directly to buyers across chat, phone, email, and text." So beyond a chat conversation, the listing says the agents also deal with buyers by phone, by email and by text. The word "directly" is Spara's: it presents the agents as holding the conversation with the buyer themselves, while human sales reps stay focused on the deals that need them.